**Q: Do I have to send the plugins beta header to validate a marketplace repository?**

No. The Validate Plugin Marketplace Repository endpoint (`POST /v1/organizations/plugin_marketplaces/validate_repository`) takes the `anthropic-beta: ce-plugins-2026-09-01` header if you include it, but it is optional. There is one condition: if you leave the beta header off, your request must carry `anthropic-version`, for example:

```
anthropic-version: 2026-10-21
```

A request therefore needs at least one of the two headers. The endpoint checks whether a plugin marketplace in a public GitHub repository would synchronize into claude.ai, and it is part of the Plugins API for Claude Enterprise organizations without HIPAA readiness enabled.